**Platforms for `tunnel-gateway` and `tunnel-client` in release 3.0.0**

`tunnel-gateway` and `tunnel-client`, the proxy image and the tunnel client image of MCP tunnel release 3.0.0 for Claude Enterprise, are built for two platforms: `linux/amd64` and `linux/arm64`. The platform list covers both images alike, namely `tunnel-gateway` at `v1.0.0` and `tunnel-client` at `v0.4.9`.